`key_profile_mismatch` is an HTTP 400 error code of Create Workspace (`POST /v1/organizations/workspaces`) in the Claude API. It signals that, after the request, the External Key and the Workspace would not have the same user profile. The External Key is the customer-managed encryption key (CMEK) configuration set with `external_key_id`, and the Workspace's user profile is attached with `user_profile_id`. A key and its Workspace must have the same user profile, or both must have none.